Kenji keeps the internal catalogue of software for an investment firm. A portfolio manager has asked to add a fund classification plugin to Claude, and Kenji's catalogue form has a field for every tool that the plugin provides, spelled exactly.

The plugin is Clarity AI, listed in the Claude marketplace. It simulates how investment funds may be classified under SFDR 2.0, the European Commission's proposed framework, and it lets users search funds by name, ISIN or CUSIP. Its listing shows four tools:

```
search_securities
sfdr20_check
sfdr20_check_by_query
interpret_sfdr20_result
```

Kenji copies the four names as written. Three of them contain the string `sfdr20`, and `search_securities` is the only one that does not. He also takes care to enter `sfdr20_check` and `sfdr20_check_by_query` on separate lines, because the Clarity AI listing gives them as two distinct tools.